**`messages` order for restating settings after compaction**

`messages` follows a fixed order when you restate an instruction, effort level or tool change after Claude API compaction (beta, `compact-2026-09-04`):

1. The compaction block.
2. Any kept turns (turns left after the block).
3. Your new `user` message.
4. The `role: "system"` message with the restated setting.

Subsequent requests leave these entries untouched and add new turns after item 4. On preserved-thinking models such as `claude-mythos-5-2`, moving the system message ahead of or among the kept turns invalidates each kept thinking block that comes after it.